# Questions a new maintainer asks about the Claude Code base action

These questions concern the base action in the anthropics/claude-code-action repository, a GitHub Action for running Claude Code.

**Where do the execution logs end up, and in what form?**
They are written as JSON to `/tmp/claude-execution-output.json`. The output format for execution logs is JSON streaming, which the action's CLAUDE.md lists among its key design patterns.

**How are timeouts enforced?**
The action enforces them through a `timeout` command wrapper.

**Which provider applies by default, and what does it need?**
The default is the Anthropic API. It requires an API key, supplied via the `anthropic_api_key` input.

**Which commands cover everyday development?**
There are five, all run with Bun:

| Command | Purpose |
|---|---|
| `bun run typecheck` | Build/type check |
| `bun run format` | Format code |
| `bun run format:check` | Check formatting |
| `bun test` | Run tests |
| `bun install` | Install dependencies |

**What is the difference between the two formatting commands?**
`bun run format` formats the code, and `bun run format:check` checks the formatting.

**How are the tests organized?**
They fall into three groups. Configuration logic is covered by unit tests, and prompt preparation is covered by integration tests. The third group, the full workflow tests, is found in `.github/workflows/test-base-action.yml`.